**Q: What does Tines say its mission is?**

Stephen O'Brien, who leads the Product team at the workflow automation company Tines, put it this way in Anthropic's case study: "Our mission is to power the world's most important workflows." He explained that this means helping teams across the full lifecycle of a workflow, which he broke into three stages. Teams build and iterate on workflows, they run them operationally in the background, and they monitor them over time "to ensure things are healthy." In O'Brien's framing, then, Tines' job covers running and watching a workflow as well as creating it.